Aiko teaches knitting on weekends and is thinking about selling hand-knit baby booties. Before buying a pile of yarn, she wants to know whether anyone is looking for them and how crowded the field already is.

Her question is the one the niche-report skill is meant for: whether a niche is worth it. The skill comes with the Keyword Research for Etsy plugin in the Claude marketplace and studies a product niche on Etsy. It covers demand, competition, the leading listings and shops, and listing ideas. It can draw on either of two starting points, a saved MakeBox report or a quick free look. Aiko has no saved report, so the quick free look is her route, and she can ask Claude whether baby booties are worth pursuing.